**Briefing: controlling Zoom Video SDK costs**

Zoom Video SDK usage is billed in participant-minutes, the sum of each participant's session duration, according to the Minutes Calculation for Billing guide in the partner-built Zoom plugin. A 30-minute session with 4 participants counts as 120 participant-minutes. The guide lives at `partner-built/zoom-plugin/skills/general/use-cases/minutes-calculation.md` in the anthropics/knowledge-work-plugins repository.

*Recommended practices.* The guide names four ways to optimize cost:

- Monitor daily usage, and set up alerts for unusual spikes.
- Track by use case to identify which features consume the most minutes.
- Optimize session duration by encouraging efficient meetings.
- Review participant patterns to identify inactive participants.

*Available tooling.* The guide's JavaScript example `getUsageDashboard()` returns an object with four parts. `currentMonth` shows usage so far, `projection` estimates the full month, `previousMonth` supplies a comparison, and `topSessions` lists the heaviest sessions. That last list is built by sorting the month's sessions in descending order of participant-minutes and taking the first 10:

```javascript
topSessions: usage.sessions
  .sort((a, b) => b.participantMinutes - a.participantMinutes)
  .slice(0, 10)
```

Because the ranking uses participant-minutes rather than elapsed time, a short session with many people can rank above a longer one with few.

*Data quality.* Any review of participant patterns rests on participant records, and the guide flags two issues with them. Participants may disconnect and rejoin, so reconnections need handling. One user may also rejoin several times, so participants should be deduplicated.